After a platform engineer named Viktor placed a proxy in front of his team's Model Context Protocol (MCP) server, requests began arriving with HTTP headers stripped or rewritten. The server answered with a generic failure, and nobody could see that the headers were the cause.

MCP 2026-07-28 has a dedicated error code for this: `-32020`, named `HEADER_MISMATCH` and carried by the `HeaderMismatchError` response. A server returns it when it rejects a request in either of two situations. In the first, the values in the HTTP headers do not match the corresponding values in the request body. In the second, required headers are missing or malformed.

For HTTP, the response status code MUST be `400 Bad Request`. Viktor changes the server to send `-32020` with status 400 in these cases, so that client logs point straight at the headers.